Before deep debugging of a Zoom Video SDK integration on iOS, a developer can run a five-minute set of preliminary checks. The partner-built Zoom plugin in Anthropic's knowledge-work-plugins repository on GitHub supplies these checks as a recommended operational convention. Its skill is entered through `SKILL.md`, and the checklist is not among the required skill files. The checklist lives at `skills/video-sdk/ios/RUNBOOK.md` and carries the title Video SDK iOS 5-Minute Preflight Runbook.